Priyanka runs cloud operations for a logistics firm. Her inventory script records the configuration of every system the team owns, except the data settings that her Anthropic organization holds for a Google project, which she copies over by hand.

The Anthropic TypeScript SDK reads and changes these through a beta resource called `dataControls`, nested under the organization's Google provider projects. Both methods take the project number as their first argument and return `BetaGoogleManagedProjectDataControls`. Below, `client` is the SDK client and `params` stands for the request parameters.

```ts
const controls = client.beta.organization.providers.google.projects.dataControls;

// GET /v1/organizations/providers/google/projects/{project_number}/data_controls
const current = await controls.retrieve(projectNumber, { ...params });

// POST to the same path
const changed = await controls.update(projectNumber, { ...params });
```

Her script needs only `retrieve`. If she later wants to change the data controls from code, `update` sends a POST to the same endpoint.